**When Zoom Windows SDK authentication or joining times out**

If authentication in a Zoom Windows SDK app times out, or an attempt to join a meeting does, the two symptoms share a likely explanation. The SDK dispatches callbacks through Windows messages, and an app that never processes them never receives the callback it is waiting for. The Zoom plugin's Windows message loop guide, in anthropics/knowledge-work-plugins, says authentication timeouts are usually due to a missing message loop and attributes meeting join timeouts to that cause as well.